**A prompt about a "reason" that couldn't be loaded**

Finding "reason" where you expected "comment" in claude.ai points to an accepted risk on an automatic control or an information-only control. For these, the Security posture page's refusal messages also replace "attestation" with "accepted risk." A prompt that warns of deleting a reason that couldn't be loaded is the variant of "Clearing also deletes any comment that couldn't be loaded," the sentence normally added to the clear confirmation after a comment failed to load.